**`bash` modified a file in a read-only memory store. Is the store corrupted?**

*I thought read-only meant nothing could touch these files. My Claude Managed Agents (beta) session runs in a self-hosted sandbox, and a shell command just rewrote a file from a store attached with `access: "read_only"`. No error at all.*

Your store is fine, and the missing error is expected. Read-only access doesn't block local changes made through `bash`, through a custom tool, or through an MCP server that you serve from the sandbox. Those can all alter the copy on disk.

What they can't do is get the change into the store. The worker, the process on your host that syncs memory files, uploads nothing from a read-only store's directory. Only the `write` and `edit` tools refuse the change up front.